**Reuse it or replace it? The `request_uri` and the authorization code compared**

Claude Platform OAuth linked billing (beta; behavior can change) hands your app two short-lived values while a customer links their Claude organization to one of your user profiles. They call for opposite recovery steps.

*The `request_uri`* belongs to a pushed authorization request, which starts the approval. It works once and expires 10 minutes after you create it. Someone who opens an expired or already used one sees an error on the approval page, and the browser isn't sent back to your app.

Your app therefore learns nothing. A closed approval page, an expired `request_uri` and a reused one all look the same: no callback. When the person turns up in your product without one, make a new pushed authorization request and send them to approve again.

*The authorization code* is what you present in the code exchange, and it lasts 5 minutes. An `unauthorized_client` refusal doesn't use it up. Confirm in the Claude Console that:

- the app has an operator service account
- the app has a default workspace that isn't archived
- that service account is a member of the workspace (the built-in workspace named **Default** is one example to choose)

Fix what's missing and exchange the same code. A saved change can take a few minutes to reach `auth.claude.com`, so a second refusal means wait and retry. Once the code has expired, the customer must approve again.

| | `request_uri` | Authorization code |
| --- | --- | --- |
| Lifetime | 10 minutes | 5 minutes |
| Failure covered here | No callback | `unauthorized_client` |
| Recovery | New pushed authorization request | Fix the setup, exchange the same code |